**My understanding is that stage 2 of the Claude Security plugin's attack-surface-analysis pipeline can point back to things stage 1 should gate. Do I have that correct?**

Yes, the two stages compose. Stage 1, Default Attack Surface Reduction, designs gates, patches that make unused code unreachable while leaving a default install's behavior unchanged. Stage 2 builds a configuration-independent map of code reachable pre-authentication, 0-click, or before a required protocol state transition. From that map, stage 2 marks its unintended-early findings as candidates for gating in stage 1 when they meet two conditions: the code is reachable in the default configuration, and default functionality does not use it.